# On-call runbook: loud and quiet failures around a compaction block

Use this runbook for a Python service that calls the Claude API's on-demand compaction beta (header `compact-2026-09-04`). The service asks for a summary, receives a signed `compaction` block, and substitutes that block for the messages it summarizes. Start by deciding whether the API complained.

## The API rejected a request

1. **A 400 with `compaction_block_misplaced`.** Summarized messages remain in front of the block. Delete them so the block opens `messages`, either alone in an `assistant` message or as the first content block of the first `user` or `assistant` message.
2. **The block contains `citations: null` and `text: null`.** Python's plain `model_dump()` added them. Move the calls to `client.beta.messages`. If the code stays on `client.messages` and serializes blocks by hand, switch to `to_dict()` or `model_dump(exclude_none=True)`.
3. **The compaction request itself was refused.** Look at the final `assistant` turn. If it ends in a tool call, send that turn's tool results before compacting.

## Requests succeed, but something is off

Two swap errors can go through without an error, so inspect the outgoing `messages`.

* **No block in the request.** Claude receives no summary. On models with preserved thinking, this also invalidates the thinking produced since the swap, and earlier thinking too unless the full history is resent.
* **Summarized messages sit behind the block.** The API sends them to Claude a second time. On models with preserved thinking, the thinking inside those messages and after them is invalidated.

If the message list is correct, compare the compaction request's system prompt and tools with those of the normal turns. On a model with preserved thinking, any difference invalidates the thinking in the turns that were kept.